**Units and timing for `max_list_cost.amount`**

`max_list_cost.amount` holds a Claude Managed Agents (beta) budget, a cap on spend, as a whole number of US cents in a string. The value `"125"` therefore means $1.25 USD. Java and PHP name the field `maxListCost.amount`, and C# and Go name it `MaxListCost.Amount`. The budget has to be supplied when the session is created. A session created without one cannot be given one afterward, and a session whose cap you removed cannot be given a new one.